A city council's staff want to ask questions across years of meeting transcripts. The developer has been slicing the text into small pieces, worried that the model will forget its instructions by the end of a very long input, and is now hunting for a larger size to opt in to.

Claude Opus 5 has a 1M token context window, the amount of text that the model can work with at once. That figure is both the default and the maximum, so the developer starts at the full size and no larger tier exists above it.

The worry about drift is addressed too. Instruction following, tool calling and reasoning on Claude Opus 5 stay consistent throughout the window. Transcripts that fit within 1M tokens can go in together, and an archive beyond that size still has to be divided.